`append_messages()` in Python has no required counterpart in TypeScript when you edit tool results with the Claude API's beta tool runner, the SDK helper that runs tools in a loop. Python needs the explicit call, and making it keeps the runner from appending the unedited original:

```python
runner.append_messages(message, tool_response)
```

Here `message` is the assistant turn and `tool_response` is the edited output of `runner.generate_tool_call_response()`. TypeScript code skips `pushMessages` entirely. After you mutate the object returned by `runner.generateToolResponse()`, the runner adds the assistant message and that mutated response to the history on its own.